**Q: I uploaded my stock spreadsheet. Why does it matter when I counted?**

In the inventory-planner skill of Anthropic's small-business plugin, everything downstream is stock divided by velocity, the units sold per day. A two-week-old count on a fast mover therefore produces a stockout date that has already passed. For this reason the skill warns against taking a count with no as-of date at face value and projecting from today.

It tells Claude to ask when the count was taken. If you counted on the 1st and today is the 15th, Claude is to either net out two weeks of sales or ask you for a fresh count on the fast movers, and then say which of the two it did.